**I'm porting an agent to Rust and can't find the tool runner or the MCP helpers in the `anthropic` crate. Which module are they in?**

They aren't in any module. The Claude API Rust SDK, which is in beta, ships neither of them.

With no tool runner to drive tool calls for you, you write the manual tool-use loop in your own code.

For MCP servers, there are two ways to work without SDK helpers. You can use the MCP connector, or you can take the tools that the MCP server offers and declare them as your own tools in the request.